**The "not `contained`" and "`null` scan" add-on tests**

Two optional tests extend a security inventory built on the Claude Enterprise Plugins API, and a job can adopt either or both. The first flags any `reach` other than `contained`, which adds `privileged`, `null` (unclassified) and values introduced later. The second flags a `null` in `content_scan` or `content_scan.assessment`, meaning no completed scan is reported. Where content scanning is off, the second can flag every plugin. Any `reach` test uses the stored value, which for an older version can understate how far it reaches.